Once a shopper mentions delivery, a grocery-ordering voice assistant adds a scheduling tool to its request, and it removes the tool again afterward. Callers hear an awkward pause at exactly those turns.

On the Claude API, the prompt cache can restart when the model, the tool definitions or a request setting changes between calls. A call after a restart loses the benefit of reading the cached prefix, and time to first token is what suffers. Adding and removing entries in `tools` mid-call is one such change; swapping the model partway through would be another.

For an application this sensitive to delay, the remedy is a steady configuration across the conversation: one model, one set of tool definitions, the same request settings from greeting to checkout. Edits to `system` or `tools` belong between conversations.